The ticket for a regional sports league's scheduling plugin lists two tasks: "go back to an old build" and "release a build we parked earlier." The developer has estimated them separately.

One call in the Claude Enterprise Plugins API does both. It sets the served version, meaning the version that members receive. An earlier version ID rolls back, and a newer ID promotes a build that was stored without being served. In Python, with a `write:plugins` key:

```python
client = anthropic.Anthropic()

plugin = client.organization.plugins.update(
    "plugin_01Hq3vX8kZcN2mB7pR4tY9wL",
    served_version_id="pluginver_01Jd5sK2nQ8wE4rT6yU1iO3p",
)
```

Only organization-owned plugins qualify, and a member-owned plugin returns `403`. Each success also pins the plugin to the chosen version, so later uploads are stored without being served until someone chooses them. Neither the API nor claude.ai can unpin it.